Fatima builds a recipe assistant on Claude Haiku 4.5. Her repeated context is split into many small blocks of a few hundred tokens each, and she fears every one is too short for Claude to reuse its work.

Prompt caching does have a minimum content length, and it depends on the model. For Claude Haiku 4.5, content must be at least 4,096 tokens long to be cached. That figure is the sum of all messages and blocks being cached, so individual blocks do not need to reach it. Fatima places her cache breakpoint, `"cache_control": {"type": "ephemeral"}`, on the last of the unchanging blocks, so that everything up to it counts toward the total. If the sum still falls short, the request is processed without caching and no error comes back.